**Q: We're on Expo. Zoom's React Native Meeting SDK supports that, yes? And is there a React Native version ceiling?**

Expo is not supported, and there is a ceiling. The `zoom-meeting-sdk-react-native` skill, in the partner-built Zoom plugin in anthropics/knowledge-work-plugins, says among its critical notes: "Current docs note React Native support up to `0.75.4`; Expo is not supported."

The skill is reporting what the docs said when it was written, so `0.75.4` is the highest React Native version those docs noted for the Zoom Meeting SDK for React Native (`@zoom/meetingsdk-react-native`). Elsewhere in the skill, `examples/setup-guide.md` covers package installation and platform requirements, and `troubleshooting/version-drift.md` is the troubleshooting document on version drift.